**If I keep clicking around on my connector's test page, will Anthropic start reviewing it?** I'm nervous about triggering something before my server is ready, and I expect to need many attempts.

**Answer:** Click as often as you need, since testing never starts a review. The test page on claude.ai brings up the **Continue with Claude** dialog box, which lets people sign up for your product from your connector, every time you click **Connect** or **Test again**.

Make this page your first stop. After Anthropic turns the dialog box on for your listing, there's no way to restrict it to testers. The feature belongs to signing in with Claude, which is in beta.